`confirmation-rules.md`, a reference file of the QuickDesign skill in the quickdesign plugin of the anthropics/claude-plugins-community repository, lists four cases in which Claude should not use `AskUserQuestion`, the tool that shows a clickable picker. They are open-ended approval where the user might want to type custom feedback, yes/no questions with no meaningful tradeoff, mid-flight progress updates, and the plan summary itself. That last item is Gate 1, the summary Claude emits before any paid generation.